A marketing director has a team of six, and each person has been using an AI assistant alone. One analyst's research never reaches the copywriter, and the same questions get asked twice. She wants a place where one person's AI work becomes the starting point for the next person's.

Type is a plugin listed in the Claude marketplace at claude.com/marketplace/plugins/type. Its listing describes Type as a shared workspace where teams build on each other's AI work, and it carries the tagline "Bring your team's context, tools, and work to Claude". That description matches the director's problem, since the workspace is meant to hold what the team produces with AI so that colleagues can extend it. The listing page has an "Add to Claude" button, which opens in a new tab.